# Annotated listing: cataloguing a book with the Claude Rust SDK

The program below uses structured outputs on the Claude API to turn a sentence into a Rust struct. The model is Claude Opus 5.6.

```rust
// cargo add anthropic schemars serde --features anthropic/schemars,serde/derive
use anthropic::{
    Client,
    types::messages::{MessageCreateParams, MessageParam, Model},
};
use schemars::JsonSchema;
use serde::Deserialize;

#[derive(Debug, Deserialize, JsonSchema)]
struct Book {
    title: String,
    author: String,
    hardcover: bool,
}

#[tokio::main]
async fn main() -> anthropic::Result<()> {
    let client = Client::from_env()?;
    let prompt = "Catalogue this donation: a hardcover Middlemarch by George Eliot.";
    let params = MessageCreateParams::builder()
        .model(Model::ClaudeOpus5_6)
        .max_tokens(1024)
        .messages([MessageParam::user(prompt)])
        .build();
    let response = client.messages().parse::<Book>(params).await?;
    println!("{:?}", response.parsed_output?);
    Ok(())
}
```

**The comment.** One `cargo add` command brings in three crates, `anthropic`, `schemars` and `serde`, and switches on two features, `anthropic/schemars` and `serde/derive`.

**The imports.** `Client` sits at the root of `anthropic`. The three request types, `MessageCreateParams`, `MessageParam` and `Model`, come from `anthropic::types::messages`.

**The struct.** `JsonSchema` supplies the schema for `Book`, and `Deserialize` lets the reply be read back into it. Each of the three keys is spelled out as a field. A map field for "other attributes" would be a poor addition, because a map, dictionary or record type lists no keys, which leaves Claude nothing named to fill. Every object in the schema should have all of its keys listed.

**The entry point.** `main` is an async function under `#[tokio::main]` that returns `anthropic::Result<()>`. It builds the client with `Client::from_env()?` and wraps the prompt as a user turn with `MessageParam::user(prompt)`.

**The call.** Naming `Book` in `parse::<Book>(params)` is what requests the format. The SDK transforms the type's schema, transmits it as `output_config.format`, and places the deserialized `Book` in `parsed_output`.